An administrator named Odile wants to skip confirmation dialogs for her company's own server. Her idea is to check the name the server announces and trust it when the name matches.

The Model Context Protocol (MCP) specification version 2026-07-28 advises against this. The name comes from `_meta['io.modelcontextprotocol/serverInfo']` in the `DiscoverResult`, the reply to `server/discover`:

```json
{
  "_meta": {
    "io.modelcontextprotocol/serverInfo": {
      "name": "ExampleServer",
      "version": "1.0.0"
    }
  }
}
```

The entry carries the server software's name and version, and servers SHOULD provide it. The server fills it in itself, though, and nothing in the protocol checks it. Its purposes are display, logging, and debugging. Clients SHOULD NOT alter their behavior because of it and SHOULD NOT base security decisions on it. Odile drops the name check and keeps the value for her log lines and the connections screen.